A vim remap with a one-character or three-character sequence does nothing in Claude Code, and neither does one that points at a target other than Escape. Such entries are ignored in `vimInsertModeRemaps`, the setting that holds INSERT-mode remaps for vim editor mode. What works is a sequence of exactly two printable characters mapped to the string `"<Esc>"`, as in `"jj": "<Esc>"`, with `editorMode` set to `"vim"`.